**payroll-prep: rounding of hours**

The payroll-prep skill in Anthropic's Small Business plugin ties the rounding of timesheet hours to the business owner. Its instruction to Claude is: "Rounding follows the owner's stated policy; with no policy, do not round at all". The rule applies at the normalizing step of timesheet intake, where hours become one row per person per day.